**Q: I'm new to this. With the Adobe Customer Journey Analytics plugin, I can actually create segments from a Claude conversation, not just read numbers, correct?**

Correct. The plugin's Claude marketplace listing says users can create and manage segments and calculated metrics, in addition to pulling metric data. It also says users get instant answers directly in the conversation. So the Adobe Customer Journey Analytics plugin covers both reading data and maintaining those two kinds of components, and its tool list includes `upsert_Segment` and `upsert_CalculatedMetric` as well as `run_Report`.